**How did we bill a customer whose token lapsed days ago?**

*We never refreshed it, yet our back end's requests still land on their account. Bug?*

It's the default. Linked billing (Claude Platform OAuth, a Beta Service) starts with operator-only authentication, which lets your operator service account bill any linked customer without that customer's access token. The request names the customer's user profile and sets `bill_to: "user_profile"` in `billing_policy`. The customer's token plays no part, so billing keeps working after it expires.

The weakness of this mode is that the user profile your code names decides who pays. A bug that names the wrong profile can bill the wrong customer. Turning operator-only authentication off removes that risk once every customer's requests use their own access token.